`amount` and `period_to_date_spend` are the monetary fields directly inside `spend_summary` in the example response of the Claude API's beta Get Spend Limit Increase Request endpoint. Both are JSON strings, not numbers, and `currency` accompanies them:

```json
{
  "amount": "50000",
  "currency": "USD",
  "period_to_date_spend": "12050.5"
}
```

This excerpt shows only three of the fields in `spend_summary`.